A researcher studying commuter habits has dozens of long interviews and wants an AI tool to consider many of them together, so that patterns across participants show up. Feeding conversations in one at a time would make the comparison harder. What matters for this is the context window, the amount of text a model can take in at once. Anthropic's case study on Quillit, the Civicom product that uses Claude to support qualitative market researchers, says that Claude's expanded context window lets Quillit process more interview data simultaneously. The case study lists this among Quillit's results with Claude and gives no figure for the window's size.